**Which response each block comes from**

Thinking completes in the first response, text is cut off at `max_tokens`, and a second Claude API request finishes the job. To build the final assistant turn, the application takes the thinking block from the first response and the text block from the second. The partial text from the first response isn't needed, because the second response's text block already opens with it and then adds the rest. Resumable Messages, a beta feature, returns the interrupted block whole in this way.